**I want a model to check each test case in my Claude eval for problems. What should go into the prompt?**

Give the auditor, a model call that reviews one eval case in isolation, three inputs: the case's prompt, its reference ("gold") answer, and a description of how the grader decides pass or fail. A template can lay them out like this:

```
PROMPT:
{prompt}

REFERENCE ANSWER:
{gold}

GRADER BEHAVIOUR:
{grader_description}
```

Add two instructions. The first is "Be conservative - only flag when reasonably confident." The second asks for a yes/no answer on each issue being checked, with a one-line reason whenever the answer is yes. This per-case audit suits sets beyond a few hundred items, and it costs roughly one cheap-model call per case.